`description` is an optional body parameter, a string or null, of the beta Update a Memory Store endpoint for Claude Managed Agents on Amazon Bedrock (`POST /anthropic/v1/memory_stores/{memory_store_id}`). It sets a new description for the memory store, a named container for agent memories. The text can be up to 1,024 characters long. Passing an empty string clears the description.

```json
{"description": "Per-user preferences and project context."}
```